**Our Compose example for MCP tunnels passes `--token-version` as 1. Is that selecting a token format? I just want to rotate the tunnel token.**

It isn't a format selector, and it is the flag you need. For MCP tunnels on Claude Platform (research preview), `--token-version` on `setup init` is a change-detection string: re-running the command with a new value triggers rotation of the tunnel token.

The flag has no default. The `1` you see is the initial value that both the Helm chart and the Compose example pass. To rotate, run `setup init` again with a different string, such as `2`, and the same output destination:

```bash
docker compose run --rm setup init --api-url=<base-url> --output=dir:/path --token-version=2
```

Here `<base-url>` is the Claude API base URL.